Mei had just moved to a new laptop for her data-entry job and wanted Claude Code to fill in web forms as it had on the old machine. She opened the `/chrome` menu in Claude Code, and the extension was listed as "Not detected".

In Claude Code's Chrome integration, that label means the Claude in Chrome extension, the browser add-on through which Claude controls Chrome, is either not installed or is disabled. On a fresh laptop, a missing install is plausible.

Mei should open `chrome://extensions` in her browser. If the extension is there but switched off, she enables it. If it's absent, she installs it; Claude Code needs version 1.0.36 or later, available in the Chrome Web Store. She can then look at `/chrome` again.